**A review step for user removal and service account rotation**

Removing a user or rotating a service account in Google Cloud calls for one extra task if that identity started agent work: go through what it created. Because access is checked at creation and not during execution, its running sessions and scheduled deployments (a beta feature) don't stop when its access ends. The items to review are the Claude Managed Agents sessions and deployments created through Claude Models on Google Cloud (Anthropic managed), Anthropic's Claude API offering reached through a Google Cloud project.